**I wrote a response handler for adaptive thinking on Claude Sonnet 4.6. We're adding Claude Opus 4.5, which needs a fixed budget. Do I write a second handler?**

The rules your handler follows carry over. Extended thinking, the deprecated mode that uses thinking type `"enabled"` with `budget_tokens`, shares four things with adaptive thinking: how thinking blocks work, how thinking is displayed, how it streams, and how it is billed. The rules for thinking with tool use apply to extended thinking too. What differs is the request: Claude Opus 4.5 has no adaptive thinking, so you set a budget, and Claude Opus 4.5 thinks between tool calls only if you send the `interleaved-thinking-2025-05-14` beta.